**Comparison: the two refresh skills in Power BI Skills - Automations.app**

The Claude marketplace listing for the plugin Power BI Skills - Automations.app names six included skills. Four of them are `power-bi-dax-measures`, `power-bi-metric-reconciliation`, `power-bi-performance-diagnostics`, and `power-bi-power-query`. The remaining two, `power-bi-incremental-refresh` and `power-bi-refresh-triage`, both have "refresh" in their names, and the listing gives them different jobs.

| | `power-bi-incremental-refresh` | `power-bi-refresh-triage` |
|---|---|---|
| Verb in the listing | Plan | Diagnose |
| Topics covered | Incremental refresh policies, RangeStart and RangeEnd filters, partition validation | Semantic-model refresh failures, stale reports, gateway issues, source changes |

Planning is the job of `power-bi-incremental-refresh`. Someone who is working out an incremental refresh policy for Power BI, deciding on the RangeStart and RangeEnd filters, or preparing partition validation is doing the work that this skill is listed for.

Diagnosis is the job of `power-bi-refresh-triage`. It fits the case in which a problem needs explaining: a Power BI semantic model failed to refresh, a report is stale, a gateway has an issue, or a data source has changed.

The vocabulary of a request is a quick test. The words policy, RangeStart, RangeEnd, and partition appear in the description of `power-bi-incremental-refresh`. The words failure, stale, and gateway point instead to the description of `power-bi-refresh-triage`.